The `sent_by_user_id` field applies to agent-owned sessions in the Compliance API's remote session transcripts, available to Claude Enterprise organizations. On a user message in such a session, it identifies the user who sent that message, provided the message can be attributed to one. In every other case its value is `null`. That includes all assistant messages and any user message for which no sender is attributable.